A warehouse inventory system written in Java talks to the Claude API with hand-built HTTP requests and has never adopted the Anthropic SDK. Its maintainer still wants the API's side of each request tied to the trace of the stock check that caused it.

Claude API spans can be connected to an application's OpenTelemetry traces without the SDK, whether the caller uses raw HTTP or another client. The application injects the active span's trace context, the identifiers that link an operation to its trace, into the request headers. In Java one line does this:

```java
W3CTraceContextPropagator.getInstance().inject(Context.current(), requestBuilder, HttpRequest.Builder::header);
```

`Context.current()` supplies the context of the active span, `requestBuilder` is the `HttpRequest.Builder` for the outgoing request, and `HttpRequest.Builder::header` is the method used to write each header. The maintainer runs the line while the stock-check span is active and before building the request.